When a proxy adds the Google access token to traffic bound for Claude Models on Google Cloud (Anthropic managed), the SDK client can be told to leave out its own `Authorization` header. Doing so rules out the other credential options on that client. The setting is `.auth(Auth::None)` in Rust, `GoogleCloudClientOptions.SkipAuth` in C#, `.skipAuth()` in Java, `SkipAuth` in Go, `skipAuth` in TypeScript and PHP, and `skip_auth` in Python.